**Operator service account in Linked billing**

The operator service account is the identity that an OAuth app uses to bill customers in Linked billing, a Claude Platform beta feature in which customers pay for Claude usage in your product through their own Claude organization. A service account is a non-human account in your Claude organization, and your back end calls the Claude API as one. The service account that you choose as the app's operator is the only account that can bill your linked customers.